**Q: I assume a candidate detector in the fraud-detection skill gets proposed if it clears most of the screening criteria, say four out of five?**

Four isn't enough. In the anthropics/healthcare fraud-detection skill, a candidate becomes a deterministic detector proposal only if it passes all five scrutiny gates:

1. Determinism
2. Citation
3. False-positive sweep
4. Non-duplication
5. Reference availability

`PROPOSE-DETECTORS.md` lists them under the heading "Scrutiny gates (why most candidates won't make it)", presenting the gates as the reason most candidates are filtered out. There is another route for some of them: a candidate that fails the determinism or citation gate but is a real recurring pattern becomes an adjudicate-time check, a markdown file read by the skill's adjudicate and synthesize prompts.